**Q: For the entity in a TRES `matchApAr` call I can just pass the bill number printed on the bill, can't I?**

You can't. As the `tres-invoice-bill-matching` skill in the TRES Finance plugin for Claude Code documents it, `matches[].entityId` must be an integer: the database `id` of the invoice or bill, read from `erpInvoices.results[].id` or `erpBills.results[].id`. It is not the human-facing `invoiceNumber` or `billNumber`. The skill records two errors for getting this wrong. Passing a string fails with "Int cannot represent non-integer value". Passing a bill number looks up nothing and fails with "One or more Bill IDs not found". Before calling `matchApAr`, which links a ledger sub-transaction to an ERP invoice or bill, fetch the record and use its `id`.